Olivia lets an agent research grant opportunities overnight for a small nonprofit. She worries about waking up to a large bill, so she sets an alarm to check on the run and stop it by hand.

A session budget in Claude Managed Agents removes the need for the alarm. The Claude Cookbook recipe "Budgets: cap what a session can spend" (July 2026) sets an enforced list-cost budget on a Managed Agents session. She can watch spend accumulate through `session.usage` events. When the cap is hit, the session pauses with `budget_reached`, which her code can catch. The cap is adjustable: `sessions.update` can raise it, lower it or remove it. If the research looks worth more money in the morning, she raises the cap with that call.